A missing default effort value carries meaning on Claude Platform: a model without one doesn't support the effort parameter, the control that steers adaptive thinking. All four current models do have a Claude API default. Three of them share `medium`, namely Claude Haiku 5.5, Claude Sonnet 5.6 and Claude Opus 5.6. The value `high` is the default for only one model in the current lineup, and that model is Claude Fable 5.2.